In review, a colleague objects to a hand-written retry around the Claude SDK call in a chip verification agent, citing the usual advice against a retry loop around the SDK. The agent runs long simulations as async tools on the Claude Messages API, answering each call with `status: "running"` and sending the outcome later.

This case is an exception. The sample Python async tool loop sets `max_retries=10`, and those retries usually take under a minute, or longer if the API says how long to wait. If they run out, the loop ends and its `finally` block stops the running simulations. An outer retry is justified here because it keeps that work alive.

If the work has to outlast the SDK's retries, catch overload and connection errors. Send the request again while calls are running, with a delay between attempts and a limit.